`bedrock-mantle` is one of the two Amazon Bedrock endpoints that the Anthropic Go SDK supports, and `bedrock.NewMantleClient` is the function that targets it. The resulting client streams over SSE (server-sent events). The function lives in the SDK's Bedrock subpackage, which also serves the other endpoint, `bedrock-runtime`, through different functions.

```go
import "github.com/anthropics/anthropic-sdk-go/v2/bedrock"
```